**Takedown gaps, copyleft and training data**

When a product hosts user-generated content but has no notice-and-takedown process, the reviewer's next step is to research whichever safe-harbor regime applies. Two other problems recur alongside that one in launch reviews: nobody can say clearly where training data came from, and a newly added dependency turns out to be under a copyleft license. These three appear as the common findings for category 4, IP, in the default launch review framework of Anthropic's Product Counsel plugin (product-legal).